Anthropic's commerce agents blueprint includes a Claude Code plugin. The blueprint, announced in a changelog entry dated Sep 2, 2026, is a working reference for building two kinds of agent with Claude: a shopping agent that acts for the customer and a merchant agent that acts for the store. The Claude Code plugin is part of what the blueprint provides.